At a university computing center, researchers reach the cluster by passing through a gateway machine first. Tomasz, who maintains their laptop setup, read that the Claude app doesn't hand credentials along to remote machines and assumed this covered the gateway too.

The gateway is a jump host, a machine that the connection passes through, and it is an exception. For an SSH session, which runs Claude Code on a remote machine, Claude Desktop leaves `GSSAPIDelegateCredentials` off on its connection to the remote machine, whatever the user's SSH config sets. At the jump host, however, Desktop follows the user's `GSSAPIDelegateCredentials` setting.

Tomasz should open each researcher's SSH config, `~/.ssh/config`, find what applies to the gateway, and remove `GSSAPIDelegateCredentials` for that host unless delegation is wanted there.